**Python snippet to request the workflow text?**

*Run finished, session idle. Using the Python SDK with Claude Managed Agents. How do I pull the dynamic workflow?*

Send the same session a `user.message` that asks the agent to print it:

```python
client.beta.sessions.events.send(
    session.id,
    events=[{"type": "user.message", "content": [{
        "type": "text",
        "text": "Print the workflow that you started the run with, word for word, in one code block. Do not start another run.",
    }]}],
)
```

Do this only after the work is done and no run is open. Keep the last sentence, because a new run would have a new workflow. The request is a paid turn, and the reply is the agent's own copy, so compare its phase names with the run's `workflow_run.created` event. The SDK sets the `managed-agents-2026-04-01` beta header for this call automatically.